**Marking the last block for caching breaks when it is a reminder**

Code that attaches a cache breakpoint to whichever block comes last in `messages` will fail on the Claude Messages API when that block is a one-turn reminder. The reminder stops rendering after the next user message, and cleared messages are left out of cache keys, so the breakpoint could never produce a match. The top-level automatic caching field already handles this by passing over such messages. Manual code must do likewise for turn-scoped system messages (`clear_at: "next_user_message"`, beta header `mid-conversation-system-clear-at-2026-08-21`), or validation returns an error like `messages.3.content.0: cache_control is not permitted on a turn-scoped system message (clear_at: 'next_user_message')`.